**Mercari's move toward human-on-the-loop development**

The Code w/ Claude 2026 session "Toward human-on-the-loop: How Mercari is transforming our software development into AI-native" featured Yu Nakai describing a change in how Mercari builds software. The session's description starts from a company where AI use was already widespread. It reported that 100% of Mercari's employees used AI and that 70% of production code was AI-involved. Alongside those figures it named a problem, which was that expertise had become trapped in individual chat logs.

Nakai's talk covered two things that Mercari built. One was Agent-Spec Driven Development, abbreviated ASDD, and the other was an Agent Harness. The company built both in order to shift from one way of working, called Human-in-the-Loop, to another, called Human-on-the-Loop. The second term gives the session its title.

The description attached one throughput figure to this work. PR throughput, where PR stands for pull request, rose about 1.6x. That figure is approximate, and it was stated for high-AI-usage engineers rather than for all of Mercari's engineers or employees.

The three numbers therefore refer to three different things. The 100% counts employees who used AI, the 70% is a share of production code, and the roughly 1.6x is a lift in PR throughput among engineers with high AI usage.